**Keeping an old approval from covering a new push**

Two people might approve a pull request that Claude Tag opened, and then more commits arrive. Unless GitHub is told otherwise, the earlier approvals can carry over to code pushed afterward. This matters whichever way a second reviewer is enforced, whether by requiring two approving reviews or by a status check you built for Claude's pull requests. In either setup, enable the GitHub setting that dismisses stale approvals when new commits are pushed.